A travel agent cancelled part of a family's tour and returned their money in two instalments. The family now asks about the second one, and the agent, who takes bookings through Razorpay, wants to see what was sent back against that booking's payment.

The Razorpay plugin for Claude lets merchants query refunds through natural conversation, and it lists four refund tools: `fetch_refund`, `fetch_all_refunds`, `fetch_multiple_refunds_for_payment` and `fetch_specific_refund_for_payment`.

The first two names mention only refunds, one in the singular and one covering all. The other two end in `_for_payment`, which ties them to a payment, and they differ in the words `multiple` and `specific`. For the agent's case, `fetch_multiple_refunds_for_payment` is the name that fits seeing both instalments, and `fetch_specific_refund_for_payment` is the name that fits looking at the second alone.